The `"ended"` value of `processing_status` tells code that a batch in the Claude API's asynchronous Message Batches API is finished. Each call to `client.messages.batches.retrieve(message_batch.id)` in the Anthropic Python SDK brings back a current status, so the call is repeated in a loop, here with a 60-second pause between checks.

```python
import time

while True:
    batch = client.messages.batches.retrieve(message_batch.id)
    if batch.processing_status == "ended":
        break
    time.sleep(60)
```